Logs from a houseplant care app show the same failure in two different conversations. In one, nobody had mentioned the page. In the other, the gardener had clearly pasted it a moment earlier.

Both cases produce `url_not_in_prior_context` from the Claude API's web fetch tool, because this code has two causes. Either the URL never appeared earlier in the conversation, or it appeared only in sources that the tool's `url_sources` parameter excludes. The app's tool definition explains the second conversation:

```json
{
  "type": "web_fetch_20260318",
  "name": "web_fetch",
  "url_sources": { "user_input": { "type": "none" } }
}
```

With `user_input` set to `"none"`, URLs in user messages stop counting. Removing that key restores the default of `{"type": "all"}`. For the first conversation, the link has to show up in a source that counts, such as a user message or a web search result.